The `disableDesktopLocalSessions` key in Claude Code's managed settings turns off Claude Desktop's local sessions, which run Claude Code on the user's computer, and it has three limits. A user can still run the Claude Code CLI on their own computer. Cowork sessions and Cowork scheduled tasks fall outside the key. Cloud sessions are unaffected as well, and an administrator turns those off with the **Cloud sessions** setting under Admin console controls. The key requires Claude Desktop v1.37937.0 or later.